**POST `/v1/organizations/desktop_config`: accepted fields**

A POST to the Admin API endpoint `https://api.anthropic.com/v1/organizations/desktop_config` replaces a Claude Desktop deployment's entire configuration document. It accepts four fields and no others: `config`, `status`, `group_settings` and `expected_version`. The first three must all be sent, including the parts that aren't changing. The fields `version`, `checksum` and `updated_at` appear in a read, but including any of them in a write returns `400`.